When a team needs a project brief that several people can work on at once, Claude can write it as a shared rich-text page. The draft appears as the user watches; Claude raises clarifying questions along the way and leaves comments that explain its choices. Colleagues on desktop or web can type in the page simultaneously, with every change saved as the work proceeds. These pages are called living documents, and Claude Docs is the feature that makes them. It needs a paid plan, plus admin enablement on Team and Enterprise.